**`client.beta.organization.federation` in the Anthropic TypeScript SDK**

`client.beta.organization.federation` is the beta namespace for organization federation in the Anthropic TypeScript SDK. It contains two resources. The `issuers` resource works with federation issuers and sends its requests to `/v1/organizations/federation_issuers`. The `rules` resource works with federation rules and sends its requests to `/v1/organizations/federation_rules`. In the code, `client` is the SDK client and `params` holds the request parameters.

```ts
client.beta.organization.federation.issuers.list({ ...params }); // GET /v1/organizations/federation_issuers
client.beta.organization.federation.rules.list({ ...params });   // GET /v1/organizations/federation_rules
```